# State table: Claude project tag writes after something is archived

In the Admin API for project tags (beta, header `ce-project-tags-2026-10-09`), a tag is a value on a project under a tag key. A tag key or a value on its list can be archived. Archiving alters no project: existing tags stay in place and the API goes on returning them. It changes which writes are still possible.

| Attempted write | Tag key is archived | Value is archived |
| --- | --- | --- |
| Resend the value the project already has | Succeeds, changes nothing | Succeeds, changes nothing |
| Set that value on a project that lacks it | Not allowed | Not allowed |

For an archived tag key, three more rules apply:

- Its value can be removed from a project.
- A project can't be given a new value for it.
- Its list can't receive added values.

**A case the table hides.** A tag key that was switched to **Any value** still has its list, although the API doesn't return that list. Values that are archived on it continue to be refused.

**How archiving meets the limits.** The two limits below treat archived items differently:

- A project can hold at most 16 tags after a request, and tags whose tag key is archived are part of that count. A project with 13 tags under active keys and 3 under archived keys is full.
- A tag key's list is limited to 250,000 values, and that figure refers to active values.

On a full project, removing the value of an archived key is a permitted write, and it lowers the project's count below 16.